Newcomers who want a practical, hands-on start with Claude Code can watch a one-hour session in which the live demonstrations are carried out against a real service. Anthropic's Claude Code specialist team leads it, and it is available on demand. The webinar is titled "Claude Code: Foundations".